# The record and the bucket: two separate things to retire

Customer-owned storage for Enterprise Frontier Safeguards (EFS), which is in beta, involves an Amazon S3 bucket in your account and a storage destination, which is Anthropic's entry for that bucket. Removing the entry doesn't remove the bucket's contents.

**The record.** Once no workspace uses a bucket that one used before, its status is **Draining**. Deleting the storage destination ends Anthropic's use of that bucket, with no way to reverse it. Not every organization may do so, and one that can't should talk to its Anthropic account team before withdrawing Anthropic's access. On Claude Platform, an eligible organization opens the [Data retention](https://platform.claude.com/data-controls/retention) page in the Claude Console, finds the row under **Storage destinations**, and selects **Delete** in the row's menu. A refusal comes with a message giving the reason.

**The contents.** That delete takes nothing out of the bucket. Transcripts, Safety Cases, and your team's responses may all remain, readable by anyone who has access to the bucket and its key. The responses are a special case among the review files: the bucket's transcripts and review roles can permanently delete Transcripts, Safety Cases, summaries, and Safety Notices, but not your team's responses. The media-erasure role can permanently delete object versions under `media/`. These deletes are possible because the bucket policy's `NobodyHardDeletesSlabVersions` statement covers `slab/`, and other prefixes have no equivalent.

**The order at the end.** After the row disappears from the Console, remove Anthropic's access. The bucket can then be deleted. If it's kept instead, empty it, earlier file versions included, before anyone uses it for customer-owned storage again.